Once he approves the first file change of a refactor, Arjun wants Claude Code to move into a looser way of handling approvals automatically.

A `PermissionRequest` hook that allows a request can return a permission update entry of type `setMode` in `updatedPermissions`. It takes `mode` and `destination` and changes the permission mode:

```json
{ "type": "setMode", "mode": "acceptEdits", "destination": "session" }
```

Valid modes are `default`, `auto`, `acceptEdits`, `dontAsk`, `bypassPermissions`, `plan`, and `manual`, which is an alias for `default`.

Where Arjun works matters. In Claude Desktop v5.1231.0 or later, Claude Code ignores a hook's `setMode` entry in local sessions and in SSH sessions to macOS or Linux. In those sessions, after the hook approves, he selects one of the permission modes that Desktop lists.